**Q: I've worked with Claude's stop reasons for a while, but `server_timeout` is new to me. When does it show up, and can I pick the work back up?**

`server_timeout` is a beta value of `stop_reason` in the Claude Messages API. It applies to requests that have Resumable Messages enabled, a beta feature that lets one turn span several requests. The value means the API ended such a request at or before its server timeout.

Treat the content you received as truncated. Then inspect `stop_details.resumption` on the response to see whether the turn can continue. If `stop_details.resumption` has the type `available`, resume the turn through Resumable Messages. Make the resume conditional on that type, since the stop reason alone is not the signal to resume.